An elevator maintenance firm relays Claude's fault diagnoses to technicians through a small Python service that rebuilds each content block from raw Claude API events. A code reviewer asks what happens, now that the `thinking-token-count-2026-05-13` beta header is on, if a delta targets a block with nowhere to put text.

It can happen. A `redacted_thinking` block, returned when part of the reasoning is redacted for safety, has encrypted data and no text field. It arrives whole in `content_block_start`, and `thinking_delta` events carrying the beta `estimated_tokens` count can follow it. Hand-built assembly has to tolerate them:

```python
delta = event["delta"]
if delta["type"] == "thinking_delta":
    total += delta.get("estimated_tokens") or 0
    block = blocks[event["index"]]
    if block["type"] == "thinking":
        block["thinking"] += delta["thinking"]
```

The redacted block is left untouched and is sent back like any thinking block. Keeping only blocks of type `thinking` would drop it silently and break the turn.